**Why some items don't arrive after moving Claude Desktop to the admin console**

A user may find that an uploaded plugin, a saved skill, or a scheduled task did not migrate to the Enterprise Admin Console organization. Claude Desktop leaves these out if that feature was off, and it leaves out optional plugins the organization wasn't offering yet. Enabling the feature or offering the plugin later won't bring the item over. To avoid the loss, administrators review **Organization settings > Desktop 3P** before sign-in, add their marketplaces on the **Plugins** page, and turn on Design and Slides when users have designs or slide decks.